**Q: My notes from last November say effort is an Opus 4.5-only beta. Still true?**

Those notes describe the launch, not what followed. The effort parameter arrived in beta for Claude Opus 4.5 on November 24, 2025, as a way to control token usage by trading response thoroughness against efficiency. On February 5, 2026, three things changed: the effort parameter stopped requiring a beta header, it gained support for Claude Opus 4.6, and it replaced `budget_tokens` as the control for thinking depth on new models. If your code tunes thinking depth with `budget_tokens` and you are moving to Claude Opus 4.6, effort is the control to adopt, since manual thinking with `budget_tokens` was deprecated for that model.